**A call-centre copilot with the occasional hold**

Support agents at an airline use a copilot on Claude Sonnet 5.5. Most turns are quick, but about 1 gap in 20 lasts ten or fifteen minutes while a supervisor is consulted, and the developer wants those resumptions to stay cheap.

Keep the 5-minute Claude prompt cache warm instead of buying the 1-hour duration. A keep-alive request replays the previous request with `max_tokens` set to 0 every 4 minutes. It suits Claude Opus 5.5 and Claude Sonnet 5.5 because their cache reads cost only 0.05x the input price.

The advice applies when only 1 or 2 gaps in 20 fall between 5 minutes and an hour and none lasts more than about half an hour. At default effort, Anthropic measured keep-alive requests (sent with `max_tokens: 1`) costing 8% to 16% less on Sonnet 5.5 and 8% to 13% less on Opus 5.5.